**I changed a setting and Claude Code acts like I never did. Where do I start?**

Run `/status` first to see which settings files Claude Code loaded. Then work through three possible causes:

- **Something else sets the same key.** It could be a higher-level settings file, the `--settings` flag, a managed source from your organization, a command line flag or environment variable, or a security key that keeps its strict value.
- **That file can't set the value.** For example, `permissions.defaultMode` values `auto` and `bypassPermissions` don't take effect from project or local settings.
- **The file didn't load.** Check it for invalid JSON or a rejected value; `claude doctor` lists the settings entries Claude Code rejected.